A competitive intelligence researcher reads that a rival's trial has a certain design and an upbeat result. She needs to know whether that was observed, estimated by the report's authors, or simply announced by the company running the trial.

Under the heading "Facts versus ideas", the style guide of Anthropic's Clinical Trial Forecast skill requires that distinction to be visible. The reader must always be able to tell a cited fact from the report's estimate, an assumption or the sponsor's plan. The guide is specific about two cases. A registered design element is the sponsor's disclosure, and so is a press release's framing; neither is ever treated as an observed fact. She should see such material attributed to the sponsor, in wording such as "the sponsor registered", and kept apart from cited results.